Analyzing tickets, triaging incoming issues and prioritizing a backlog are the three situations that call for the sample agent in Anthropic's create-cowork-plugin skill, according to the agent's own description. It is given two tools, `Read` and `Grep`, is colored cyan, and has `inherit` as its model setting:

```markdown
name: ticket-analyzer
model: inherit
color: cyan
tools: ["Read", "Grep"]
```

These four frontmatter lines (the `description` field that sits after `name` is omitted here) belong to `ticket-analyzer`, the agent of the `engineering-workflow` example plugin in the knowledge-work-plugins repository.